A grant-writing assistant reaches Claude through the `bedrock-mantle` endpoint on Amazon Bedrock. It also measures each draft's token length before sending it. The developer wants Claude Opus 5.6 and has the ID `global.anthropic.claude-opus-5-6` in hand.

That ID is for a different endpoint, `bedrock-runtime`, which covers the `InvokeModel` and `Converse` APIs. The order of work for a `bedrock-mantle` caller is:

1. Look for Claude Opus 5.6 in the supported models of `bedrock-mantle`.
2. If it isn't listed, plan to call `bedrock-runtime` instead.
3. Before changing endpoints, check support for every feature that the app uses.

The third step matters here because the assistant depends on token counting, which is one of the features to confirm. The developer should verify it before rewriting the calls, not after.